Volunteers come and go at the nonprofit where Sofia handles technology. She would like an app that lets newcomers into a whole project of Zoom whiteboards, shows who is on it, and takes people off when they leave.

Four of Zoom's classic OAuth scopes, the named permissions tied to Zoom APIs, apply to project collaborators, as listed in the reference of the partner-built Zoom plugin for Claude. `whiteboard_project_collaborator:read` and `whiteboard_project_collaborator:read:admin` cover Get collaborators of a project. `whiteboard_project_collaborator:write` and `whiteboard_project_collaborator:write:admin` cover Share a project to new users, Update project collaborators, and Remove the collaborator from a project.

The plain forms are described as handling a user's project collaborator information and the `:admin` forms the account's. Sofia requests one read scope for the roster and one write scope for adding, updating and removing volunteers.